# Four misconceptions about the size of an Agent Skill

An Agent Skill is a package of instructions for Claude. Its main file, `SKILL.md`, opens with YAML frontmatter holding the Skill's metadata: a `name` and a `description`. New authors often hold one of these mistaken beliefs about length.

**"Everything in every Skill is loaded from the start."** It is not. At startup Claude has only each Skill's name and description. It opens a `SKILL.md` once that Skill turns out to be relevant, and it reads further files only when it needs them.

**"On-demand loading means `SKILL.md` can run long."** Loading later does not remove the cost. From the moment the file is read, its tokens compete with everything else in the context window. That window is a public good: the system prompt, the conversation so far, the metadata of other Skills and the request itself all draw on it.

**"The metadata fields are optional and can be any length."** Both fields are required and both are capped. `name` stops at 64 characters. `description` stops at 1,024 characters and must not be empty. XML tags are forbidden in either one.

**"More background is always safer."** The better starting point is that Claude is already very smart, so a Skill should add only the context Claude does not have. Put three questions to every passage: "Does Claude really need this explanation?", "Can I assume Claude has this information?" and "Does this paragraph justify its token cost?"